**Q: The commercial-legal plugin puts one privilege banner on everything, and I leave it on when I send a redline across. Right?**

Wrong on both counts. The plugin's practice profile (Anthropic's claude-for-legal GitHub repository) sets a work-product header, prepended to every analysis, memo, review or assessment, that depends on the user's role. Lawyers get:

```
PRIVILEGED & CONFIDENTIAL — ATTORNEY WORK PRODUCT — PREPARED AT THE DIRECTION OF COUNSEL
```

Non-lawyers get:

```
RESEARCH NOTES — NOT LEGAL ADVICE — REVIEW WITH A LICENSED ATTORNEY, SOLICITOR, BARRISTER, OR OTHER AUTHORISED LEGAL PROFESSIONAL IN YOUR JURISDICTION BEFORE ACTING
```

The header is to be removed from externally facing deliverables, such as counterparty-facing redlines and stakeholder summaries forwarded outside legal. The profile also says to confirm the correct marking for your jurisdiction and matter.